`completed` is the value of `status.type` that shows a member finished a course on Claude Academy, Anthropic's site of courses on using Claude. It appears on the enrollment, the member's record in that course, which Claude Enterprise organizations list through the Admin API. The badge is no substitute for this check: some courses have no badge, and a badge can be deleted or revoked. In the Python SDK:

```python
client = anthropic.Anthropic()

for enrollment in client.organization.academy.enrollments.list(
    order_by="updated_at", order="asc", limit=1000
):
    if enrollment.status.type == "completed":
        print(enrollment.course_id)
```